Monday morning finds an engineering manager behind after a week at an offsite. Hundreds of messages have piled up, and what he wants to know is simple: what was decided while he was away, and what is now waiting on someone to act.

The Enterprise Search plugin in the Claude marketplace has a command for catching up:

```
/digest
```

It generates daily or weekly activity summaries. The summaries are grouped by topic, and action items and decisions are highlighted. A weekly summary fits his absence, while a daily one covers a shorter gap. The command differs from the plugin's `/search`, which answers a specific query across all sources; `/digest` summarizes activity, which suits him because he does not yet know what to ask about.